**A thorough look at an inherited codebase**

Mei has just taken over a five-year-old inventory service from a colleague who left. She owns the repository now and wants a serious vulnerability hunt, today, along with proposed fixes she can inspect.

The Claude Security plugin for Claude Code is the on-demand deep-scan layer for this. It runs a multi-agent scan, in which several Claude agents share the work, over either a whole repository or a diff. Findings are independently reviewed, and the ones she chooses become patches that she reviews and applies herself.

Mei can scan the full repository now and later scan only a set of changes, such as a branch's diff or a single commit. Change scans and patches require Git, while a full scan works in any directory. She should scan only code she owns or has permission to test.